**A plugin that works in Cowork but not in chat**

When a Claude plugin functions in Cowork and Claude Code yet cannot be used in chat, that pattern matches a plugin referencing a local MCP (Model Context Protocol) server. Availability on every surface, chat included, comes from the other kind: a plugin that references a remote MCP server. Plugins may bundle either type of server or both, so checking which one is referenced shows where it will work.